"Please stop once you have spent about three dollars," reads the system prompt of a competitor-pricing agent at a bicycle retailer. The developer does not trust a polite request, and the team plans to switch Claude models next quarter.

On Claude Managed Agents, a session budget replaces that sentence. It is a dollar cap on what one session can spend, and the platform enforces it as a hard stop, pausing the session at the cap or a fraction past it. It works on any model that has a list price, so it continues to work after the switch if the new model has one.

The retailer starts its sessions from a deployment. A deployment applies the same budget to each session it starts, so every pricing run gets the identical per-session cap.